**How is Claude's on-call work charged, and can I stop it from running up a big bill?**

Work done by Claude Tag on-call, the feature that puts Claude on call for incident response in Slack, is billed to your organization as usage. To control the cost, you can cap that usage with a monthly spend limit. Outside setup, changing the monthly spend limit is something an Owner can do. A Claude Tag admin on the Enterprise plan can edit the on-call's Access bundle (its connections, repositories, and skills) and set per-channel access, but the spend limit is listed only among the Owner's controls. On-call is available on the Team and Enterprise plans.